Tomás, a site reliability engineer at an online retailer, entered his log server's address with `:4318` on the end, because that is where the server listens. Activity from Cowork sessions in the cloud is not turning up.

For cloud sessions, Cowork monitoring (Team and Enterprise plans) needs the OpenTelemetry collector available on port 443, the port an `https://` URL uses when it names no port. When the URL names another port, such as `:4318`, events from cloud sessions can fail to reach the collector. Tomás can leave the collector on its current port. He puts a load balancer or reverse proxy that listens on port 443 in front of it, then enters that front end's URL, with no port, in the **OTLP endpoint** field in **Organization settings > Data and privacy**. He saves and starts a new Cowork session to test it.